**If my tool hands back JSON text, how does Claude's script turn it into numbers it can add up across regions?**

It parses the string with `json.loads`. Below is a Python batch script Claude might write under programmatic tool calling on the Claude API, where code in a code execution container (`code_execution_20260120` or later) calls your tools:

```python
regions = ["West", "East", "Central", "North", "South"]
results = {}
for region in regions:
    rows = json.loads(await query_database({"sql": f"<sql for {region}>"}))
    results[region] = sum(row["revenue"] for row in rows)

top_region = max(results.items(), key=lambda item: item[1])
print(f"Top region: {top_region[0]} with ${top_region[1]:,} in revenue")
```

Your `query_database` tool appears as a function that is awaited and receives its inputs as one dict. Each region's rows collapse into a revenue sum, `max` picks the winner, and the `print` outputs only that region and its total. State in the tool description that it returns JSON.